# A Pairing Session on a Slow Research Agent

Two engineers are reading transcripts from an agent built on the Claude API.

**Priya:** Every tool call has a paragraph before it explaining the plan. Our interface never displays those. Do they cost us time?

**Tomas:** They do. Output is written token by token, so each token we avoid shortens the time to finish. That covers thinking tokens too, even when nobody sees them.

**Priya:** Then I'll add a system prompt line telling it not to write between calls.

**Tomas:** Treat that as an experiment. It qualifies for testing because no one reads the text. The danger is quality: on long tasks, that commentary can help the model keep its place. Run it on our eval, the scored task set, and watch the longest tasks.

**Priya:** Does it behave the same on every model?

**Tomas:** No. Some Claude models write progress updates, and on those the notes between tool calls are returned as thinking blocks. Anthropic's thinking documentation lists which models do this. Read the migration guidance for our target model before you write the instruction.

**Priya:** The final message rambles as well. It retells the whole search before giving the finding.

**Tomas:** Give the agent a tool whose job is to submit the final answer, and make its schema the output we want. We could call ours `submit_finding`. For an agent, no output shape is tighter, since the answer is whatever fills that schema.

**Priya:** And the schema goes through the eval too?

**Tomas:** Yes, because a shape can squeeze out content the task needs.